**Q: I'm adapting the shopping agent from `anthropics/commerce-agents`. What does it say to do if a gift's age marking doesn't suit the recipient?**

Anthropic's `search-discovery` skill tells the shopping agent to read a product's age marking against the recipient's age. When the two do not match, the agent has two permitted choices: leave the item off the shortlist, or show it with the mismatch stated.

This is part of a wider rule for items bought for someone else. The agent is to surface the practicalities that the product attributes carry, and the skill names sizing, batteries, noise, and the age marking. It raises them where they matter for this recipient, so relevance to the particular person decides which ones are mentioned.